**Get Activity Summaries (Claude API, beta)**

Get Activity Summaries is an endpoint in the beta part of the Claude API, listed under the organization analytics reference in a group called Summaries. It is called with the HTTP GET method, and it returns activity summaries for a date range. The summaries are organization-wide, so they describe activity across the whole organization.

```
GET /v1/organizations/analytics/summaries
```